**Result column, Claude API latency search: what goes in it, and in what order?**

Time comes first, then quality, then cost per task. The time figure is a ratio to the baseline (your current setup), given with its interval.

The baseline number must come from the same pass as the change. In a measured latency search, which weighs many changes on an eval, a pass runs a set of configurations over the same tasks, interleaved, and the baseline is always among them. A configuration is one combination of model, effort and thinking. If caching was measured in the first pass and another lever in a later one, each row of the options table is compared with the baseline from its own pass.